**Which Agent SDK sessions have history worth compacting**

Earlier turns exist in some Claude Agent SDK sessions and not in others. In streaming input mode, multiple prompts share one connection, so history builds up. A resumed session also brings its previous turns along. A brand-new one-shot `query()` has none, because its context is empty at the start. Since summarizing requires prior messages, sessions like the first two are where the `/compact` command should be sent.